**Q: How do I debug `otelHeadersHelper failed` in Claude Code?**

Start by running `/status`, which shows the failure detail, such as the script's exit code followed by its error output. `otelHeadersHelper` is the script that supplies headers for Claude Code's OpenTelemetry export, and the warning means it failed or printed output that doesn't meet the requirements.

Fix the script so that it exits 0 within 30 seconds and prints a JSON object of string header values on stdout. If your organization deploys the script through managed settings, ask whoever maintains them to fix it. Until the script works, exports fail and your telemetry backend gets nothing from the session.